**Do I have to keep polling to find out when one of my scheduled agents gets paused?**

No polling is needed. In Claude Managed Agents (beta), a scheduled deployment is the resource that starts agent sessions on a cron schedule, and every change in its lifecycle emits a webhook event. When a deployment is paused, unpaused, or archived, your application can be notified through webhooks and react right then. These notifications are grouped as **Deployment events** among the supported webhook event types. Keep them apart from the **Deployment run events** group, which reports the outcome of each scheduled run rather than changes to the deployment itself.